An incident-response assistant on Amazon Bedrock swaps its tool list as an investigation moves from one stage to the next. It ran on Claude Mythos 5.1, and after the move to Claude Mythos 5.2, later turns start failing with 400 errors.

The cause is the prefix check, which fails when `system`, `tools`, or earlier messages change mid-conversation and thinking blocks are then sent back. On Claude Mythos 5.2, a request that fails it gets a 400 error. On Amazon Bedrock, that error is a breaking change from Claude Mythos 5.1.

Code that makes such changes between requests should be tested against `claude-mythos-5-2`. Run a session with the `thinking-binding-controls-2026-08-01` beta value and `prefix_mismatch_behavior: "drop_block"`, log `input_transformations`, and fix every `prefix_binding_mismatch` entry. Keep the history append-only, which also keeps the prompt cache warm.